A freelance developer is adding a product-description writer to an online shop's admin page, with Claude on Amazon Bedrock sending its text in pieces. He has started drafting a separate handler for every kind of item that arrives, and the code is growing longer than the job seems to deserve.

Most of those handlers are unnecessary. Bedrock's `converse_stream` function yields several event types, such as `messageStart`, `contentBlockStop`, `messageStop` and `metadata`, but for basic text generation only `contentBlockDelta` events matter. They contain the actual generated text chunks to display to users. His Python loop can pick those out and let the others pass:

```python
response = client.converse_stream(messages=messages, modelId=model_id)

for event in response["stream"]:
    if "contentBlockDelta" in event:
        chunk = event["contentBlockDelta"]["delta"]["text"]
        print(chunk, end="")
```